**Which tag do the new images get?**

When you fill your registry for a Kubernetes upgrade of self-hosted Claude Managed Agents, the tag comes from the release you are installing. Extract the new archive, build the images from it, push them, and label them with its release number. One item already in the registry must survive any cleanup, since certain sessions that exist today keep relying on it: the old sandbox image.